`limited` networking on a Claude Managed Agents environment (the sandbox configuration) is partly checked when a session is created. If it blocks a host belonging to one of the agent's MCP servers, `sessions.create()` returns a 400. Two other problems pass through creation unnoticed: a wrong credential, and a blocked host that the agent reaches only from inside the sandbox at run time. Each of those shows up only when the agent first tries to use it.